A take-over in the Claude SDK tool runner (beta) means sending the assistant message and the `tool_result` blocks yourself from the loop in order to deny a call. In Python and C#, the tool function still runs after a take-over. Go has no take-over at all. For these three SDKs, gate approval inside the tool function by returning a "user declined" result instead of executing.